A platform engineer at a media company runs most services on GKE and Cloud Run. He needs a model that is good at calling tools, and he wants to hear from someone with a similar Google Cloud setup before he recommends one.

Justin Watts, a Distinguished Engineer quoted on Anthropic's Claude on Google Cloud page, described such a setup. He said that getting a model as powerful as Anthropic's Claude on Vertex AI "is a win-win that makes life so much easier." Watts named the two wins: "We get a model that excels at tool calling on a comprehensive platform that integrates with our core Google Cloud workloads like GKE and Cloud Run — that's the magic." The first half matches the engineer's need for tool calling, and the second matches his existing services. The assessment is Watts's own, about his company's workloads, and names no specific Claude model version.